A support engineer browsing the anthropics/oncall-kit GitHub repository finds a thread about unreliable automated tests and wonders whether it records a real outage. It does not. The file `test-fixtures/corpus/threads/INC-2007.md` is marked "FICTIONAL — test fixture", meaning it is sample data.

The thread opens with a bot reporting that the `ci-flaky-test` alert is firing. A made-up on-call engineer then scopes the problem by comparing the failure rate per pipeline over 6 hours against the previous day:

```
sum(ci.test.failures) by (pipeline)
```

The engineer next checks the timeline, using the releases feed and merges to `ci/` paths in the last 2 hours, and reads one full failure log from the log store. The root cause is given as a "flake cluster on one runner class" and the fix as "skip + capacity note". At the +19m mark, metrics are back to baseline and the incident is resolved.